**Q: The Admin API shows one of our Claude keys as `"archived"`, but nobody remembers an archive button for keys. Can we bring it back?**

You can't. In the Claude Admin API, `status: "archived"` marks an API key that was deleted, and **Delete** on the Claude Console's API keys page is permanent. You still see the key because deleted keys keep appearing in List API Keys.

The state that can be reversed has a different value. Disabling a key sets its `status` to `"inactive"`, and re-enabling it makes the status `"active"`. Re-enabling isn't possible while **Allow creating new API keys** is turned off for the organization. For the archived key, create a new one and deploy it where the old one was used.